A replacement `max_list_cost` on a Claude Managed Agents session budget may sit above or below the previous cap. The one constraint is that it be strictly greater than the session's consumed list cost, meaning its spend so far at public list rates. A value equal to or under that spend makes the update fail with a 400 carrying this message:

```
budget.max_list_cost must be greater than the session's consumed list cost
```